**`retrieve_advanced` in the Claude Cookbook RAG guide**

`retrieve_advanced` is the Python function that runs the reranking pipeline in the Claude Cookbook's "Retrieval augmented generation" guide (July 2, 2024). It takes a query and a `SummaryIndexedVectorDB`, the guide's vector database class. `initial_k` (default 20) sets how many candidates the search fetches, and `k` (default 3) sets how many remain after Claude reranks them in `rerank_results`. The function returns the reranked results and a new context string.

```python
def retrieve_advanced(
    query: str, db: SummaryIndexedVectorDB, k: int = 3, initial_k: int = 20
) -> tuple[list[dict], str]:
    initial_results = db.search(query, k=initial_k)
    reranked_results = rerank_results(query, initial_results, k=k)
    # new_context is built from reranked_results
    ...
    return reranked_results, new_context
```